**`scripts/check.py` in anthropics/commerce-agents**

`scripts/check.py` compares the derived parts of the merchant agent's Managed Agents version with the code they come from. The system prompt file `system.md` is derived from `merchant_agent.prompt`, and the custom tools declared in the manifest `agent.yaml` are derived from `merchant_agent.tools.registry`; the script checks each against its origin. It also compares the lists of merchant tools and presentation tools printed in `merchant-agent/managed-agents/README.md` with their sources.